**Q: Now that Claude has skills, I figure MCP is on its way out and we can drop our servers. Fair?**

No. Anthropic answers this in its December 19, 2025 article on skills and Model Context Protocol (MCP) servers: skills do not replace MCP, because the two solve different problems. MCP provides connectivity to external tools and data. Skills provide procedural knowledge for using that connectivity effectively. Anthropic adds that "Most powerful workflows use both." Its meeting prep example shows the split. A Notion MCP connection searches, reads and creates pages, while Notion's Meeting Intelligence skill defines which pages to search, how to structure outputs and what sections to include.